**Retrying a settings write after an uncertain result**

Suppose a script updates an organization's default Claude Code managed settings and gets back HTTP `503`. The script cannot assume that nothing was saved, because the write may already have taken effect. Sending it again is a safe response. This behavior applies to Update RBAC Group Default Claude Code Managed Settings, `POST /v1/organizations/claude_code/managed_settings/rbac_group_default`, part of the Claude Code Managed Settings API, which is in beta and available only to Claude Enterprise organizations.